**No Import… button in Claude Desktop on 3P**

A user of Claude Desktop in third-party (3P) mode may look for a way to bring in claude.ai chats and find no **Import & export** page in Settings, or find the page saying import is turned off with no **Import…** button on it. Both are signs of the default state, in which the import wizard is disabled. The fix belongs to the administrator, who sets `enabled` to `true` under `claudeAiImport` in the managed configuration.